A purchasing manager is puzzled. Her company's ERP and its Microsoft 365 account are both connected, so why is she still being asked to hand over the list of vetted vendors and files that already live in Microsoft 365?

The `onboarding` skill of the Claude for Manufacturing plugin normally skips a document request when a live connector covers it, but these two cases are never skipped, each for a stated reason. The approved supplier list is always requested because the ERP holds vendors, not which of them are approved for what. Anything kept in Microsoft 365 is always requested because that connector reads documents but does not know which one is the template.

So she should drop the approved supplier list and the relevant documents into the intake step herself, even with both systems live.